**Messages missing the cache I can live with. When does a thinking change take out the tools and system prompt portion too?**

On the Claude API, two thinking-related changes can do that. The first is a new `thinking.type` or `budget_tokens` value: messages miss, and the cached tools and system prompt can miss depending on the model. The second is a new top-level effort on Claude Opus 5, Claude Sonnet 5, Claude Fable 5, Claude Mythos 5 and earlier models, where both parts of the prompt cache can miss.

Other Claude models, such as Claude Sonnet 5.5, keep the tools and system prompt cached through a top-level effort change, although messages can still miss. For planning, assume that any change of type, budget or top-level effort invalidates everything.